People in an older sales channel on Slack complain to Sunita, their administrator, that mentioning Claude no longer gets an answer. They see a notice, or no reply at all, while other channels work normally.

One thing to check is the Claude Tag version setting for that scope (a channel, a workspace, or the whole organization). Where a scope is still set to **Legacy (disabled)**, a channel mention gets a notice or no reply instead of an answer.

Sunita opens the channel's page on the **Channels** tab under **Claude's access** at `claude.ai/admin-settings/claude-tag` and looks at the version. The choices are **New**, or **Inherit** on a workspace or channel. **Legacy (disabled)** can't be selected. Most controls there need the Owner role or, on the Enterprise plan, the **Claude Tag Admin** permission.